Retrying might not rescue a Claude Opus 5.6 request whose schema demands something the input never mentions, such as a publication year for an undated article. Under strict tool use or structured outputs, the model can invent the year or return output that fails the schema. The field should become optional or accept `null`, and a prompt that says to return `null` needs a schema that permits it. Instead of `nullable`, list the original schema and the null type together:

```json
{"anyOf": [{"type": "integer"}, {"type": "null"}]}
```

The keyword that does this is `anyOf`.